**Showing users a status line while Claude is busy**

A chat interface built on Claude Platform can tell its user what is happening during a long task. For the stretch when Claude is thinking, short streamed lines naming the current work are available as thinking titles. For an agent moving from one tool call to the next, Claude can write brief text notes in the gaps without its reasoning being revealed, and those notes are called progress updates.